The Equity Research Tear Sheet produced by the tear-sheet skill in the S&P Global plugin (GitHub repository anthropics/financial-services) has a default length of 1 page. The skill's stated reason is that equity research tear sheets are conventionally single-page and "density is the point." If the user requests more space, it extends to 2 pages. Its sections are listed in priority order, beginning with Company Header, Business Description, Valuation Snapshot and Consensus Estimates, and when the sheet is constrained to one page they are cut from the bottom.